A conference-planning product has a lead agent that brings in other agents for speakers, rooms and travel. Organizers want a side panel listing each helper as it starts, waits for input or shuts down, without the backend polling.

Claude Managed Agents (beta, header `managed-agents-2026-04-01`) represents that extra work as multiagent threads within a session, and three webhooks report on them:

- `session.thread_created` fires when an additional agent called by the session's agent starts work, or when the session's advisor is consulted.
- `session.thread_idled` fires when an agent in a multiagent interaction is waiting for input.
- `session.thread_terminated` fires when a child thread was archived or exhausted its retries.

The panel should not label every new thread a helper agent, since an advisor consultation opens one too. All three events also fire for each thread of a workflow run.